**"A classifier had no result" in Claude Approvals**

**A classifier had no result** is the title that the **Claude Approvals** check shows when it fails because a rule's own `if` needs a classifier's answer and the run gave none. It applies to both no-answer values, `error` and `incomplete`. An override behaves differently: when an override needs the missing answer, the rule's own `verdict` stays in place. Claude Approvals, which decides who has to approve a pull request from rules in your policy file, is in public beta on Team and Enterprise plans.